For decades, a credit union's core accounting has run on an old mainframe, in programs that few current staff can read comfortably. The architect responsible has been asked for a plan to move it to modern infrastructure and is looking for concrete methods to start from.

One part of Anthropic's on-demand webinar "Claude Code in Financial Services: From Analyzing Data to Modernizing Legacy Systems" is devoted to legacy code modernization. It covers practical approaches to two related efforts: COBOL-to-cloud migrations, meaning moving legacy COBOL systems to the cloud, and mainframe modernization. Both apply to the architect's assignment. The webinar also includes a live demonstration of how to migrate legacy COBOL systems to the cloud, so she can see an example alongside the approaches it describes.